# Design Note: Changing Tools Across Platforms and Models

**Goal.** One agent runs on several platforms that serve Claude, and it must gain and lose tools as a conversation proceeds.

**Mechanism.** The agent will use mid-conversation tool changes, a beta feature of the Claude API. Two beta headers enable it, and they differ in how a tool may be supplied. "By reference" means naming a tool already declared in `tools[]` with a `tool_reference`. "By value" means placing the full definition in the `tool_addition` block.

| Header | Supplies tools | Platforms |
|---|---|---|
| `inline-tools-2026-09-15` | By value or by reference | Claude API, Claude Platform on AWS, Claude Models on Google Cloud (Anthropic managed), Microsoft Foundry |
| `mid-conversation-tool-changes-2026-07-01` | By reference only | The sole option on Bedrock Mantle and Vertex |

**Consequence.** By-reference changes work under both headers, so they form the shared code path. Additions that carry a full definition are limited to the four platforms in the first row, where `inline-tools-2026-09-15` also handles removals.

**Model constraint.** Supported models by family:

- Opus: Claude Opus 4.8, 5, 5.5 and 5.6
- Fable: Claude Fable 5, 5.1 and 5.2
- Mythos: Claude Mythos 5, 5.1 and 5.2
- Sonnet: Claude Sonnet 5.5 and 5.6, but not Claude Sonnet 5
- Haiku: Claude Haiku 5.5

**Alternative considered.** The server-side tool search tool lets Claude discover tools on its own from a large library without every definition being loaded, which suits cases where few tools matter per request. It also preserves the prompt cache, since discovered schemas are appended and nothing is swapped out. It was set aside because this application, not Claude, decides when the tool set changes.